When only the finished answer of a tool-using Claude API agent matters, stepping through each turn is optional. The beta SDK tool runner stops iterating once Claude makes no further tool calls, and whatever it yielded last is the response to use. To skip the iteration code and run the whole loop in one call, most SDKs provide a one-shot method, named `runner.until_done()`, `runner.runUntilDone()` or `RunToCompletion()` depending on the language.